**A draft that feels shaky**

Fatima, a hospital operations analyst practicing consulting cases, has written a recommendation on a restaurant expansion case. Something about it seems thin, though rereading hasn't revealed what.

Before finalizing, she can request a review from Claude by pasting the draft into the conversation with pointed questions:

"Here's my draft recommendation for the restaurant expansion case: [paste your analysis]. Is my logic sound? What assumptions am I making that I haven't tested? What would make this recommendation stronger?"

A request like this gets specific feedback from Claude on logical gaps, weak conclusions, or missing analysis. Timing matters here: Fatima asks while the recommendation is still a draft, so she can test the assumptions that Claude flags and revise before she calls it finished.